`"$defaults"` in an `autoMode` list of Claude Code's `managed-settings.json` affects how that list combines with the built-in Auto mode rules. In third-party (3P) deployments, Claude Desktop v4.16336.0 (2026-11-03) changed this for local Code sessions and Cowork tasks. An `allow` list without `"$defaults"` replaces the built-in exceptions. A `soft_deny` or `environment` list without it adds to the built-in rules. Auto mode may ask or block more as a result.